Where could a powerful admin token travel by accident? The maintainer of a comic-shop pull-list assistant asks this before managing service accounts with the beta `anthropics/anthropic` Terraform provider on the Claude API, because his team's shells send Claude traffic through a caching gateway.

There are two routes to close. First, an `ant` CLI profile that already exists keeps the base URL from its first login, even when a later `org:admin` login passes `--base-url`. He sets it directly afterwards. Second, if `ANTHROPIC_BASE_URL` names a proxy or gateway, the provider can send the admin token there, so every Terraform command starts with the variable removed:

```bash
ant auth login --profile admin --scope org:admin --base-url https://api.anthropic.com
ant profile set base_url https://api.anthropic.com --profile admin
env -u ANTHROPIC_BASE_URL terraform plan
env -u ANTHROPIC_BASE_URL terraform apply
```

The login itself works only for an organization admin and makes `admin` the active profile.